Tomás, a technical writer working in his second language, drafts long prompts in a word processor to catch typos and then pastes them into his terminal. He would rather see mistakes where he types.

Claude Code has spell checking for this: it can underline misspelled words in the prompt input as he writes. The feature is off by default. He needs aspell, hunspell, or ispell on his `PATH`, and can then add `"spellcheck": { "enabled": true }` to `~/.claude/settings.json`.

Its reach is narrow. Only the text in the input box gets checked, never Claude's replies and never his files, so it won't proofread the manuals he is editing. Checking also doesn't happen while the input box is in shell mode, `Ctrl+R` history search, or voice dictation. In screen reader mode, Claude Code checks nothing at all.